`message-threads-2026-08-12` and `compact-2026-01-12` are the two beta headers that a Claude message thread (an append-only conversation) needs for threshold compaction, which summarizes context at a token trigger. Both headers and the `compact_20260112` edit go on the create request and on every request after it. As fixed fields of the thread, they have to remain unchanged, and that includes the edit's `trigger`. The combination works on the Claude API, Claude Platform on AWS, and Claude in Microsoft Foundry.